A discount percentage limited to 0 through 100, or a postcode of bounded length, needs constraints that Claude's structured outputs do not support at the API. How you define the schema decides what happens next. With Pydantic in the Python SDK or Zod in the TypeScript SDK, the constraint is stripped from the outgoing schema and checked on the client. A raw schema in `output_config` travels as written, unsupported keywords included. The keywords concerned are `minimum`, `maximum` and `multipleOf` for numbers, and `minLength` and `maxLength` for strings.